Sample inputs can show Claude what a well-formed tool call looks like, for instance a full job number in `{"project_id": "MEG-2024-0233"}`. The Claude Messages API checks such samples against `input_schema`, the tool definition's JSON Schema for parameters, and returns a 400 error if any sample isn't valid against it. Supplying samples is optional. When a developer includes them, they go in the tool definition's `input_examples` list.